The settings file of a self-hosted Claude Managed Agents server holds every email setting except the password, on both Docker Compose and Kubernetes. That covers `mail.host`, `mail.port`, `mail.from`, `mail.recipients`, `mail.username` and `console.url`. The password stays out of the file and is set in the server's environment as `CMA_MAIL__PASSWORD`.

```yaml
mail:
  host: smtp.example.com
  from: cma-server@example.com
  recipients:
    - alerts@example.com
  username: mailer
console:
  url: https://cma.example.com
```